Usage of a scholarship-finder agent has grown to many sessions at once, and its operations engineer must decide how to host the browsers. Her first draft is a shared pool of browser processes running beside the application code.

For the beta browser toolset in Claude's Python and TypeScript SDKs, the recommended layout differs. Every session gets a dedicated, minimal-privilege container or VM for its browser. Inside it, the browser runs as a non-root user, and the root filesystem is read-only where the browser allows that.

The application code that calls the Claude API stays outside the browser's container, since it holds the API key and the conversation. The split has a consequence: the toolset runs in the application's process, so the browser no longer shares its filesystem and must be treated as remote.